**Why managed Windows users should skip the website installer**

A Windows user who installs Claude Desktop from claude.com/download without an administrator's approval can be offered the legacy `.exe` install. It lacks the virtual machine that Claude Desktop runs for tasks (work with files and tools on the device), so Claude can do less in them. For managed devices running Claude Desktop on third-party (3P), the app in third-party inference mode, the administrator deploys the `.msix` package or the offline installer. Users are told not to run the interactive single-device installer from the website, which is called Claude Setup (`Claude Setup.exe`).